The `error` field in the input of a Claude Code `StopFailure` hook identifies which kind of API error ended the turn. It holds one of eleven values: `rate_limit`, `authentication_failed`, `oauth_org_not_allowed`, `account_on_hold`, `billing_error`, `invalid_request`, `model_not_found`, `server_error`, `max_output_tokens`, `cloud_credential_error`, or `unknown`. The list has no separate entry for overload. When the API answers with an HTTP `529` overloaded response, Claude Code sets `error` to `server_error`.